**Q: With only 700 people, I'd guess NBIM's Claude usage came to maybe a few thousand conversations in the first year. Am I close?**

That guess is far too low. Anthropic's financial services guide to building autonomous AI agents reports that Norwegian Bank Investment Management (NBIM), which manages Norway's sovereign wealth fund, logged more than 350,000 conversations in Claude within the first year, despite having only 700 users. The guide gives two further counts for the same period: more than 65,000 projects and more than 172,000 files created across the organization. Those projects and files covered uses ranging from investment analysis to HR support.